A static credential, the fixed API key or bearer token that Claude sends to a remote MCP server in a request header, shouldn't be used to identify the user. On Claude Team and Enterprise plans, an Owner enters the credential for the whole organization, so every member's requests carry the same key. If the server's tools need to act as the individual user, the server should use OAuth instead.